While building an internal admin tool in an HTTP client, Tomás has to fill in two boxes, method and URL, for the action "change this person's role in a Workspace". Out of habit from other services he typed `PATCH`, and he is unsure where the person's ID goes.

For the Claude API's Update Workspace Member endpoint, a beta organization endpoint, the method is POST. The host is `https://api.anthropic.com` and the path is `/v1/organizations/workspaces/{workspace_id}/members/{user_id}`. Tomás therefore sets the method box to POST and enters this URL, with his own IDs filled in for the two variables:

```
https://api.anthropic.com/v1/organizations/workspaces/$WORKSPACE_ID/members/$USER_ID
```

The Workspace ID comes after `workspaces/`, the User ID comes after `members/`, and the new role travels in the JSON body as `workspace_role`.